**`"thinking": ""` in a response**

`"thinking": ""` appears in a `thinking` block of a Claude Messages API response when the request didn't ask for a summary of the thinking. An empty string doesn't mean the thinking was free, since it's billed as output all the same. In one example on `claude-opus-5-6`, a reply consisting of the letter `C` counted 31 output tokens. Choosing a lower effort level brings token use down. The block looks like this:

```json
{
  "type": "thinking",
  "thinking": "",
  "signature": "EosnCkYICxIMMb3LzNrMu..."
}
```